Mei evaluates libraries for her agency before client work starts. She'd like to watch Claude stream a reply through Apple's Foundation Models framework, and she doesn't want to build a throwaway app with a chat screen just to see it.

The repository of `ClaudeForFoundationModels`, Anthropic's beta Swift package, already contains what she needs. `Examples/ClaudeExample` is a runnable command-line target that streams one chat turn through `LanguageModelSession` to the terminal and shows token usage at the end. Running it requires a macOS 27 host.

```sh
ANTHROPIC_API_KEY=<key> swift run ClaudeExample "What should I see in Kyoto?"
```

To see an answer about recent events, Mei passes `--search`, which enables server-side web search for the turn:

```sh
ANTHROPIC_API_KEY=<key> swift run ClaudeExample --search "Top spaceflight news this week?"
```